**Since our upgrade, the project has two IDs. Will grouping by tag split its spend into two buckets?**

Not if the upgrade copied the classic project's tags. An upgrade creates a project with a `chan_` ID while the classic project keeps its `claude_proj_` ID. In a report by project tag from Claude Platform's usage and cost analytics API (beta), copied tags put the usage of both IDs under the same tag value. With `group_by[]=tags.claude_project[cost_code]`, for instance, both would be under `CC-4410` if that was the copied value.

That lasts until a tag changes on either one of the IDs. An upgrade that didn't copy tags is different: usage under the `chan_` ID from before a tag is set on that ID has no tag value.